**Q: My Claude Code mod's counter showed 2. I pressed the button three times in another terminal, came back, pressed once, and it jumped to 6. I expected 3. Bug?**

That's the intended result if your `onPress` re-reads the store before writing, like this:

```javascript
const saved = Number((await $.store.get('count')) ?? 0)
await $.store.set('count', saved + 1)
```

Local sessions on your machine that run the mod share one `$.store`, where it saves values. The other session's three presses took the stored count from 2 to 5. Your press read 5 and saved 6, so the count it shows and saves includes those three. A result of 3 would have meant they were overwritten. Another session's write can still be lost if it lands between the `get` and the `set`.